**The API lists a share from Priya's plugin to a teammate, yet he says he can't use it. How can both be true?**

A share that appears in the Claude Enterprise Plugins API does not always give access. A listed share gives access only while that kind of sharing is turned on for your organization in claude.ai, so check there whether sharing with named members is enabled.

The API can't change the share itself. Shares exist only on member-owned plugins, such as Priya's, and they are read-only: `GET /v1/organizations/plugins/{plugin_id}/shares` reads them, and no endpoint creates, edits or removes one. Organization-owned plugins have no shares; installation settings control who can use those.